**Q: Our new identity provider sends emails as first.last@example.com, while the old one sent flast@example.com. Will Claude work out that these are the same people?**

It won't. When you switch a Claude or Claude Console organization to a new identity provider (IdP), the email attribute used for single sign-on (SSO) and for SCIM provisioning must exactly match what the previous IdP used, for every user. If the addresses don't match exactly, those users are provisioned with duplicate accounts.

In your example, someone known as flast@example.com would get a duplicate account under first.last@example.com. Check this before you begin the migration: make sure both the SSO and the SCIM email attributes in the new IdP carry the same addresses that the old IdP sent.